"Impact assessment house style" is a section of the practice profile template in `ai-governance-legal`, the AI Governance plugin from Anthropic's claude-for-legal repository. It records what triggers an AI impact assessment, the assessment's format and depth, who signs off, and a section-by-section template structure. That structure comes from the seed impact assessment, a prior assessment that the team shares during the cold-start interview. When no seed assessment was provided, a baseline structure is used and carries the note "Baseline structure. Update after completing first assessment."